A CIO or IT leader planning to deploy Claude Science inside a research organization can find answers to the questions such leaders ask, along with customer examples and a rollout roadmap, in one Anthropic document. Before reaching deployment, that document also explains when to use which Claude surface. It is Anthropic's Claude Science product guide, written about Claude Science, the company's life science application in beta.